`user_profile_id`, `safeguards_storage`, `transcripts_storage` and `external_key_id` are the fields to set when the Claude Platform Admin API creates an Enterprise Frontier Safeguards (EFS) workspace linked to a customer with their own bucket:

- `user_profile_id` takes the customer's user profile ID.
- `safeguards_storage` and `transcripts_storage` each take the customer bucket that you registered.
- `external_key_id` takes the customer's key, and applies only if you registered one.

The request needs a credential that can attach storage. The customer link can't be changed later, and a key attachment is permanent.